`s3_mount` and `s3_object` resources affect what a budget update does in a Claude Managed Agents session on Amazon Bedrock. Changing `budget`, the session's spend ceiling, through the beta Update Session endpoint (`POST /anthropic/v1/sessions/{session_id}`) restarts the work that the budget stopped, and in a session with either resource type this restart also starts the sandbox if none is running. The update succeeds even if the sandbox does not start. In such a session, `session.error` events report a failed mount or copy, or a `working_directory` that cannot be created, and they can report other causes.